**Q: Where does my API key go when I call Claude from PHP, and which class do I instantiate?**

In the Anthropic SDK for PHP, the API client class is `Anthropic\Client`. Its constructor takes your key through the named argument `apiKey`. One way to supply it is to read the `ANTHROPIC_API_KEY` environment variable:

```php
<?php

use Anthropic\Client;

$client = new Client(
  apiKey: getenv('ANTHROPIC_API_KEY') ?: 'my-anthropic-api-key'
);
```

The `getenv()` call fetches the variable, and the `?:` operator falls back to the string on the right when the variable is unset or empty. The value `'my-anthropic-api-key'` is a placeholder, so set the variable to your real key. The resulting `$client` is the object you use for Claude API calls such as `$client->messages->create(...)`.